**I run regional sales and dread building the QBR deck. Is it true Claude can build one from Salesforce data?**

Yes, Anthropic's Artifacts page shows this as an example made with Claude Slides. The user connects Salesforce and sends this prompt:

"Pull Q3 pipeline, closed-won, and churn for my accounts from Salesforce and make a 10-slide QBR deck for my regional leadership. Lead with the number against the target, then top wins, top risks, and next quarter's plan. Keep it to one chart per slide."

The deck that comes back follows the requested order. It opens with the number against target, moves through top wins and top risks, and closes with next quarter's plan. It arrives ready to edit.